`client.messages.parse()`, available in the Python and TypeScript SDKs for the Claude API, checks a structured-output response against its schema automatically. Given cut-short JSON, it raises an error. Given empty `content`, it leaves `parsed_output` null. Both situations can follow a `schema_enforcement_failed` stop on Claude Opus 5.6 or Claude Sonnet 5.6. The method reads the first `text` block, whereas the JSON is in the last one, so requests that use server tools should go through `messages.create()`.

```python
response = client.messages.parse(...)
if response.parsed_output is None:
    ...  # content was empty
```